**`/claude-api hillclimb`**

`/claude-api hillclimb` is described by the `single-agent-loop` skill, part of Anthropic's single-agent-loop-kit repository, as the command that tunes a prompt, skill or tool description against an eval. An eval here is the set of scored tasks used to compare a system before and after a change. The command is one of six that the skill's steps hand off to while moving a multi-agent system toward one agent loop.

```
/claude-api hillclimb
```